`app/api/sessions/route.ts` in the Deal Desk solution app implements two Claude Managed Agents calls: `sessions.list` and `sessions.create`, the latter with agent, environment, resources and vault. A second file, `app/api/session/[id]/route.ts`, implements `sessions.retrieve` and `sessions.delete`. Deal Desk is Anthropic's workshop sample in anthropics/cwc-workshops, and its `solution/` app is the finished reference with every route handler filled in.